# Comparing the four creator types in `created_by`

When the Anthropic Terraform provider reads an Amazon Bedrock memory store (a named container for agent memories) through the data source `anthropic_beta_bedrock_memory_store`, the read-only `created_by` attribute names the caller that created the store. The whole attribute is null when no creator was recorded. Its schema has four nested attributes, and their fields differ.

| Nested attribute | Fields | What the fields hold |
|---|---|---|
| `iam_user_actor` | `arn`, `iam_user_id` | The IAM user's ARN at the time of the request, and the user's unique ID |
| `person_actor` | `issuer`, `subject` | The person's identity provider, and the person's subject at that provider |
| `role_actor` | `arn`, `role_id` | The IAM role's ARN, and the role's unique ID |
| `root_user_actor` | `arn` | The root user's ARN |

Three of the four have an `arn` field. The exception is `person_actor`, which describes a person by identity provider and subject instead.

Two of the four pair the ARN with a unique ID: `iam_user_actor` has `iam_user_id`, and `role_actor` has `role_id`. By contrast, `root_user_actor` has a single field, `arn`.

The IAM user case comes with a caveat about renaming. `created_by.iam_user_actor.arn` reflects the ARN as it was when the request was made. Renaming an IAM user changes the user's ARN and leaves the ID as it was, so after a rename the recorded ARN can differ from the user's current one while `iam_user_id` still matches.

Every field in these four nested schemas is a read-only String.